**Worked example: following one session through a Claude Code self-hosted environment**

An Enterprise organization has enabled self-hosted environments, a public beta on Team and Enterprise plans that is off by default. It created an environment in claude.ai admin settings, which is a named destination for cloud sessions that groups a set of runners. A runner is a program on a host inside the company network that executes sessions, much like a self-hosted CI runner. Priya, a developer, wants Claude Code to fix a failing test, and that single task is her session.

Priya starts a cloud session at claude.ai/code, selects a repository, and chooses the company's environment. Anthropic's control plane puts the session on that environment's queue. A runner claims it from the queue, clones the repository she selected, and starts a Claude Code process on the company's host to run it.

For the clone, the runner authenticates to the git host with credentials that the organization configured. Priya's repository is on GitHub Enterprise Server, one of the two standard choices along with GitHub. A different git host would have been possible had the session been started with an `--environment` dispatch from the terminal.

Because the company's git host is internal, it is reached from inside the network, as are the internal services that the session calls. Traffic to Anthropic goes outward as HTTPS to `api.anthropic.com`, and it covers queue polling, the session's event stream and, by default, model inference. Sessions can also reach a short list of further hosts. At no step does Anthropic open a connection into the company's network.